**How do I tell "page the network team" from "page whoever owns the secrets" when an MCP server fails?**

Look at the error type on the `session.error` event. Claude Managed Agents (beta) uses two for MCP (Model Context Protocol) server failures.

`mcp_authentication_failed_error` goes to the secrets owner. The server rejected the credential from the attached vault, or it demanded authentication and no matching credential was configured, or an OAuth token refresh failed.

`mcp_connection_failed_error` usually goes to the network or server team: a network error, a timeout, or an HTTP failure unrelated to authentication. One cause belongs to neither group, though. The same error appears when your organization has turned off the MCP connector in the Claude Console, and that is an organization admin's setting.